ai-visibility-answer-position is one of the skills in AI Visibility - Automations.app, a plugin in the Claude marketplace on claude.com. According to the plugin's listing, the skill classifies documented recommendation placement. The description carries a limit: the skill does this without claiming a universal AI ranking. It belongs to a set of 14 skills that the listing calls evidence-based.